Should the log's name live in a config file, or be looked up on every run in case it changes? A developer at a parking-payments app is deciding this while building a checker for Anthropic's signed record of access events.

It can be fixed in config. Claude Platform keeps one Access Transparency transparency log (beta, read through the Compliance API) for each organization, identified by a string called the origin:

```
axt.anthropic.com/<your organization UUID>
```

The origin never changes for the life of the organization. Every checkpoint, the signed statement committing to the log's contents, states it, which lets the checker confirm that a checkpoint belongs to this organization's log.

The developer copies the UUID from the Organization page in the Claude Console (`platform.claude.com/settings/organization`) and builds the string herself. She does not read it from an API response, since that API is the thing being verified.